**I've run plenty of AWS integrations. For Zoom Video SDK recordings that aren't landing in S3, CloudTrail is the place to look, right? Which events?**

Yes. For Zoom Video SDK BYOS (Bring Your Own Storage), where Zoom writes cloud recordings directly to your S3 bucket, the BYOS guide in the partner-built Zoom plugin of Anthropic's knowledge-work-plugins repository recommends checking AWS CloudTrail for `AssumeRole` or `PutObject` errors. Its example command looks up `AssumeRole` events:

```bash
aws cloudtrail lookup-events \
  --lookup-attributes AttributeKey=EventName,AttributeValue=AssumeRole
```

Both names tie back to the Cross Account Access setup, in which the IAM role's trust relationship allows `sts:AssumeRole` and the IAM policy grants `s3:PutObject` on the bucket's objects.